**`--approve-harness` sets the reference hash**

`--approve-harness` is a flag on the eval scaffold's runner in `/claude-api hillclimb`. Passing it records the hash of the harness files, and later runs are measured against that record, exiting 2 if their hash differs. The flag is the user's to run. An unattended round, one proceeding with nobody watching, must never include it, even when a mismatch has just halted the runner.